A single request to Claude Opus 5.6 can carry 256 tools under strict tool use, where Claude 5.5 and earlier models allow 20. Developers moving to Claude Opus 5.6 also no longer need to stay within the caps on union-type and optional parameters. Schemas must still respect the other JSON Schema limitations, such as setting `additionalProperties: false` on every object in a strict tool's `input_schema`. The rules that were relaxed are known as the complexity limits.